Turning on **Check files** (beta, off by default) makes Inference hooks in Claude Enterprise send your AI security server a file frame for each file that a file check covers, then wait for the verdict. Some uploads fall outside that coverage. Turning the switch off has two side effects: **Send file content** goes off with it, and your file size limit no longer applies. When you re-enable **Check files**, **Send file content** remains off until you turn it on yourself.